**After a planned key change our key set lists two public keys. How does a receiver know which one verifies a given agent token from self-hosted Claude Managed Agents?**

The token tells you. Read `kid` from the JWT's header and verify with the key whose ID has the same value. When that key is an RSA key, the algorithm is `RS256`.

The key set itself sits under the issuer URL, the address where you publish your public keys, at `<issuer>/.well-known/jwks.json`. For an issuer of `https://agents.example.com`, that is:

```
https://agents.example.com/.well-known/jwks.json
```

There is one exception. If the Managed Agents server sets `jwks_uri`, the key set is at that URL, and the MCP server or gateway fetches it from there.